**Q: I'm new to this and keep seeing "builder brief" in the Claude Academy builders course. What is it, and is it a one-time assignment I can throw away?**

Hold on to it. In Claude Academy's "AI Fluency for builders" course, a builder brief is a reusable context document that you give AI at the start of any project. The course suggests thinking of it as onboarding for your AI collaborator, and it carries your values, constraints and context.

You create the brief in the first lesson's exercise, called "Build your builder brief". After that, you reference it in exercises throughout the course.